**We have a wrapper on our SSH hosts that finds the Claude Code binary on its own and starts it. It isn't listed in any managed settings. Will `/resume` in Claude Desktop work with it on Amazon Bedrock?**

Not as it's set up now. On Amazon Bedrock, `/resume`, which continues a Claude Code session that is saved on the host, isn't available with a launcher that isn't named in the host's Claude Code managed settings and locates Claude Code itself.

To use `/resume` with a corporate launcher, make two changes:

1. Name the launcher in the host's Claude Code managed settings.
2. Set `claudeCodeProcessWrapperEnabled` to `true` on the device.

Resuming requires Claude Desktop 6.28899.6 or later and a Linux or macOS host.